**Top-level `output_config.effort` and cached prefixes**

The top-level `output_config.effort` field in the Claude Messages API covers the entire request. It also shapes the rendered prompt. As a result, sending a different value on a later request can invalidate prefixes that prompt caching stored during earlier turns. In the Python SDK the field is an argument to `client.messages.create`:

```python
response = client.messages.create(
    model="claude-opus-5-6",
    max_tokens=4096,
    messages=[{"role": "user", "content": "Compare microservices and monoliths"}],
    output_config={"effort": "medium"},
)
```